**Q: How big can each Claude Agent SDK setup get?**

A single agent scales to one context window. Subagents, the workers that a lead agent spawns, scale to a few delegated tasks per turn. A dynamic workflow, which is a script executed by the Claude Code runtime, scales to dozens to hundreds of agents per run.

Workflows have limits too. The runtime keeps up to 16 agents running concurrently, fewer on machines with limited CPU cores, and caps a run at 1,000 agents. Work beyond the concurrency limit waits in a queue until a slot frees up. Running many subagents also uses substantially more tokens. Dynamic workflows need Claude Code v2.1.154 or later, bundled with Python's `claude-agent-sdk` 0.2.90 and up.